# Worked Example: Finding the Earliest Claude Code Version for a Set of Needs

A developer wants to know the earliest Claude Code release that offered five capabilities. The method is to find the version that introduced each one and take the highest number.

**Need 1: switching conversations without leaving the tool.** The `/resume` slash command, which switches conversations within Claude Code, arrived in 1.0.27.

**Need 2: sharing a conversation.** The `/export` command was new in 1.0.44 and quickly exports a conversation for sharing. The running answer rises to 1.0.44.

**Need 3: running on native Windows.** Support was added in 1.0.51, with one condition: it requires Git for Windows. The running answer becomes 1.0.51.

**Need 4: using a Bedrock API key.** Version 1.0.51 also supported Bedrock API keys, which are provided through this environment variable:

```
AWS_BEARER_TOKEN_BEDROCK
```

The running answer stays at 1.0.51.

**Need 5: referencing a 600-line file with an @-mention.** An @-mention is a file reference typed with `@`. Before 1.0.53, mentioned files were truncated at 100 lines, which a 600-line file exceeds. Version 1.0.53 updated the limit to 2000 lines, and the file falls within it.

**Result.** The five versions are 1.0.27, 1.0.44, 1.0.51, 1.0.51 and 1.0.53, so 1.0.53 was the first release to meet every need, provided Git for Windows is installed. Without the fifth need, 1.0.51 would have been enough.